**Who picks the content type on a file upload: me or the SDK?**

*New to the Anthropic TypeScript SDK. Does it work out the MIME type for `client.files.upload()`, or must I always state one?*

It depends on what you hand over. When you pass a `File` or a `fetch` `Response` directly, the SDK sends the content type that object is already carrying. An upload with no type, a stream being the usual case, goes out as `application/octet-stream`.

If you want a specific type, set `type` when you build the upload, in either `new File()` or the SDK's `toFile()` helper:

```typescript
import Anthropic from "@anthropic-ai/sdk";

const client = new Anthropic();

await client.files.upload({
  file: new File(["my bytes"], "file.txt", { type: "text/plain" })
});
```

With `toFile()`, the same `{ type: ... }` object is the third argument.